**Change request: create an AWS KMS key for Claude Platform CMEK**

*Summary.* Create a KMS key so that one Claude Platform workspace can use a customer-managed encryption key (CMEK), meaning a key held in our own AWS account.

*Preconditions in Claude, to be confirmed before approval.*

- CMEK has been turned on for our organization.
- The Compliance API is on.
- Anthropic has approved us for Access Transparency.
- The Claude Console sidebar does not show **Account managed by AWS**. If it does, close this request and follow the CMEK setup for Claude Platform on AWS.

*People and access.* The Claude side is handled by an Organization Admin, the role that Claude Platform requires. (An Owner or Primary Owner would be needed on Claude Enterprise.) The AWS engineer holds `kms:CreateKey` and `kms:PutKeyPolicy`. Because we restrict AWS KMS access by IP address, the network team must allow Anthropic's outbound IP addresses.

*Target workspace.* We will use a new workspace that retains data. Reusing the current one was rejected, because the data already in it would stay under Anthropic's key. The review of features that CMEK turns off or changes is a Claude Enterprise prerequisite, so it isn't listed here.

*Implementation.* Save the completed CMEK key policy as `key-policy.json`, substitute the key's region for `<REGION>`, and run:

```bash
aws kms create-key \
  --region <REGION> \
  --description "Anthropic CMEK" \
  --key-usage ENCRYPT_DECRYPT \
  --policy file://key-policy.json
```

*Output.* Record `KeyMetadata.Arn` in this ticket for the Organization Admin.